**I only care about the back office. What does the operator side show in each Claude for commerce example?**

Each of the four runnable examples has a merchant portal, the operator-facing half, built over fictional data. In retail, you get a daily digest, staged restocks and listing fixes, and the analysis delegate (the merchant agent's optional read-only query helper) over a SQL view. Travel offers an occupancy calendar and rate moves that apply to a date window.

The telecom portal shows plan mix, price moves that state which lines are affected, and regulated fees that are protected. Entertainment covers event pacing, hold releases that add real capacity, and price moves that preserve fees.